A support engineer clicks to let the agent run a shell command, and either nothing happens or the buttons pop back. The assistant-ui × Claude Managed Agents quickstart (anthropics/claude-quickstarts) separates three symptoms around its Allow/Deny gate.

When approving does nothing, suspect two servers on port 3000 or a raced confirmation. Run `lsof -ti:3000 -sTCP:LISTEN`, look for a 400 on `/confirm`, and re-open the chat to re-fold the current `requires_action`, the stop reason listing what awaits approval.

When the gate reappears, the optimistic settle (showing it answered early) likely rolled back because `/confirm` failed. The response body names the real error.

The third is this message:

```
400 no non-archived thread is waiting on tool_use_id
```

It indicates confirmations that were sent one at a time and raced. They must be batched into a single `events.send`.